In a Slack thread where Claude was drafting an event budget, a freelance caterer who had joined as a guest posted the wrong price sheet and deleted it ten minutes later. Owen, the event planner, considers it gone.

It's gone from Slack, but it may remain in Claude Tag's session transcript, the record of the thread's work that Anthropic stores. Deleting or editing a message or file in Slack doesn't remove it from a transcript that already includes it. An edit wouldn't have helped, since transcripts also hold earlier versions of edited messages.

The caterer's guest status makes no difference. Messages from other people in the conversation, guests included, become part of the transcript the same way and are held as the organization's data. Owen should assume that the price sheet stays in the transcript if Claude had already been shown it.